**Questions and answers: moving from Claude Pro to a Claude for Work account**

*I already use Claude Pro. Is a Work account the same kind of product?*
No. Pro is a consumer product, as are Claude Free and Max, and so is Claude Code when used from accounts on those plans. Claude for Work, which covers an organization's Team or Enterprise plan, is a commercial product like the Anthropic API. Consumer privacy information is kept separately from the commercial information.

*Do the Consumer Terms of Service follow me into the Work account?*
They do not apply to use of a Claude for Work plan where Anthropic acts as the data processor, and the same is true of Anthropic's Privacy Policy. That policy covers how personal information is collected, used, and shared when Anthropic acts as a data controller in providing Claude services to your organization.

*Could someone at my organization get a copy of my activity?*
The Primary Owner, the person your organization designates to manage Work accounts, can request access to your user data through data exports. Conversations with Claude, uploaded files, and usage patterns may all be in an export.

*Who chooses the features I see?*
Your organization does. It sets which Claude services and features your Work account can reach and may limit certain functionality.

*Can I be removed?*
Yes. A Primary Owner can take away your access to the Claude for Work plan account if necessary.

*Whom do I ask about data privacy in the Work account?*
Anthropic encourages you to contact your organization's account owner or owners.